An IT administrator at a logistics firm clicked **Connect** for a vendor's connector in Claude and approved the consent screen. Her company's identity provider signs the assertions, and the vendor identifies each customer by a tenant ID. She assumes the job is finished.

One step is still hers. Express admin setup belongs to Enterprise Managed Auth (Claude Team and Enterprise plans), where Claude presents a signed token called an identity assertion in place of per-user OAuth consent. The vendor returns its tenant ID, its own ID for the customer's workspace, as `aud_tenant`. What follows depends on who issues the assertion:

- **Claude-issued**: Claude fills in the tenant ID.
- **Identity provider-issued**: the administrator enters the tenant ID in the identity provider.

She is in the second case, so she enters the vendor's tenant ID in her identity provider herself.